Editing, validating, and deploying a service each appear as a tool name in the CodeWords plugin for Claude: `edit_service`, `validate_service`, and `deploy_service`. Two more names refer to implementations, `list_service_implementations` and `set_active_implementation`. The remaining service tools of CodeWords are `view_service_code` and `list_user_services`, which brings the group to seven. CodeWords is listed in the Claude marketplace as a way to build automations and websites from conversation.